On Kubernetes, the Anthropic Helm chart is what installs the tunnel stack for an MCP tunnel. The stack runs inside your network and dials in with the tunnel token, and until it does, a tunnel created in the Claude Console carries no traffic. The Helm deployment supports both the programmatic-access flow and the manual flow for authenticating. MCP tunnels on Claude Platform are a research preview, so request access first.